**No utility class for a one-off step**

A migration step that runs once needs no reusable helper, and a simple feature needs no settings beyond what was asked. Claude Opus 4.5 and Claude Opus 4.6 tend to add such things, so a prompt can exclude unrequested features, refactors, "improvements" and cleanup around a bug fix, then add:

```text
- Abstractions: Don't create helpers, utilities, or abstractions for one-time
operations. Don't design for hypothetical future requirements. The right amount of
complexity is the minimum needed for the current task.
```

Both sets of limits, labeled Scope and Abstractions, belong to Anthropic's sample prompt to minimize overengineering.